**Our code is split over many repositories, and most of them are private. I assumed the Sourcegraph connector for Claude only handles one public repo at a time. Am I right?**

No, that assumption is mistaken. According to its listing in the Claude marketplace, the Sourcegraph connector works across your entire codebase, and the listing explicitly includes private and multi-repo setups. It names four capabilities that the connector enables there: semantic code search, symbol lookup, file retrieval and repository navigation. These come from connecting Claude to Sourcegraph's code intelligence APIs. A team with many private repositories therefore matches the kind of setup that the listing says the connector covers.